A corporate development analyst trying the Deal Desk sample wants to know what the research agents are told about targets that run on custom-built software, and at which point in a deal that should be examined.

The guidance sits in the Brightline Motion seed memory, a fictitious prior-deal entry in the Deal Desk workshop for Claude Managed Agents (repository anthropics/cwc-workshops). Its lesson reads: "integration risk is the silent killer. Any target with bespoke internal systems gets an integration-complexity score BEFORE LOI. Weight this heavily." LOI means letter of intent. The instruction has three parts: it covers any target with bespoke internal systems, the score comes before the LOI is signed, and it carries heavy weight. The timing follows from the invented deal itself, in which the acquirer signed the LOI first and walked away later, once integration proved far longer than scoped.